**Short, hands-on AI lessons for life scientists with no AI background**

Bench researchers, computational scientists and clinical scientists working in the life sciences can start learning to use AI without having used it before. Claude Academy offers them lessons that run between 2 and 7 minutes, the majority of which are practical exercises done directly in Claude. These lessons make up the beta course called AI Fluency for Scientists.